A volunteer coach needs to complete a short league registration form with plain, well-labeled boxes, and he would rather type the answers himself than have Claude work them out. The user-driven approach of the `/pdf-viewer:fill-form` command, from the PDF Viewer plugin in Anthropic's knowledge-work-plugins repository, is meant for simple, well-labeled forms like this one.

Claude calls `display_pdf`, the tool that opens a PDF in the viewer, with this option set:

```
elicit_form_inputs: true
```

The server then detects the form fields and prompts the coach to enter values before the viewer opens. Once he has answered, the filled PDF is displayed, so the first thing he sees in the viewer is the form with his entries already in place.